**A limited beta that ended in retirement**

"Limited beta" was the label on the Claude Cowork feature that took messages from a user's phone and had Claude do the work on their computer. The feature carrying that label was Dispatch. Its beta is not ongoing, because the feature was retired. People who took part in the limited beta decide for themselves whether to move their Dispatch memory and chats, which don't move otherwise.